**Localizing search results for a Bedrock agent**

Search results can be localized when a Managed Agents agent on Amazon Bedrock is told roughly where the user is. Four strings describe that place, and any of them may be left out: a city name (`city`), a region or state name (`region`), an IANA timezone identifier like "America/Los_Angeles" (`timezone`) and an ISO 3166-1 country code of two uppercase letters (`country`). In the Anthropic Terraform provider, they make up `web_search.user_location` in the `anthropic_beta_bedrock_agent` resource.

```terraform
web_search = {
  user_location = { country = "US" }
}
```